**Answering an in-process teammate's permission prompt remotely**

When an in-process agent teammate in Claude Code raises a permission prompt, that prompt needs an answer from the user. On December 3, 2026, Claude Code 2.1.336 added another place to give that answer, namely Remote Control. A person following a session through Remote Control could from then on respond to such a teammate's prompt there.